**I don't have the signed settlement agreement saved anywhere yet. I can still close the matter in litigation-legal without it, can't I?**

Yes, you can. The matter-close skill in Anthropic's litigation-legal plugin includes a step that prompts for a related document, such as the settlement agreement, the final order or the dismissal, and asks for its path if one is available. The skill marks this as not required. When a document is supplied, it goes on the "Related doc" line of the closing entry appended to the matter's `history.md` file.